# On-call runbook: users report incomplete or declined answers from Claude

Use this runbook when a service built on the Claude Messages API returns partial text or no answer even though its requests succeed. The `stop_reason` field on each response gives the reason that generation ended.

**Step 1: Determine whether the request enabled Resumable Messages.** This beta feature lets one turn span multiple requests. If it is on, go to step 2. If it is off, go to step 3.

**Step 2: Resumable Messages is enabled.**

- For `server_timeout`, a beta value, the API ended the request at or before its server timeout. Regard the output as cut off. Look at `stop_details.resumption`, and resume the turn if its type is `available`.
- For `max_tokens`, `tool_use`, `pause_turn`, `refusal`, or `model_context_window_exceeded`, apply the Resumable Messages steps. The actions in step 3 are not the ones to use for these requests.

**Step 3: Resumable Messages is not enabled.**

- `max_tokens` means the output reached the cap that the request itself set in `max_tokens`. Either increase that number or continue the response.
- `model_context_window_exceeded` points to a different limit: the response filled the model's context window. Handle the output as truncated.
- `refusal` means Claude declined to respond. Read `stop_details`, then retry the request on a fallback model.

**Step 4: Record the finding.** Note the `stop_reason` value, the contents of `stop_details`, and whether Resumable Messages was enabled. The two size-related values deserve separate entries in the ticket, since one comes from a request parameter and the other from the model's context window.